Building the IAM roles yourself for customer-owned storage on Amazon S3 (Enterprise Frontier Safeguards, beta) still depends on the CloudFormation template, from which you copy every role's permissions and complete trust policy. Look in `TranscriptsRolePolicy` and `ReviewRolePolicy` for the permissions of the `transcripts` and `review` roles. The names aren't yours to choose: each role takes the exact name in its ARN, with one role for every ARN. Those ARNs appear in the Claude Console's **Create in AWS** step when you select **Your own tooling**.